Two images are worth telling apart when an agent runs the Azure SQL Database engine locally in a container: the SQL Server image, and the real Private Preview image of Azure SQL Developer. Having the agent use the Private Preview image rather than the SQL Server one is part of what Microsoft's agent skills teach, according to their Claude plugin marketplace listing. Those skills make up the Azure SQL Developer plugin.